Players of a board-game companion app paste links to publishers' rulebooks and ask who wins a tie. The developer has been pulling text out of those pages and PDFs with a fragile script and would like Claude to read them instead.

The web fetch tool retrieves the full content of specified webpages and PDF documents. Through the Messages API it is available on all models on the Claude API, Claude Platform on AWS, and Claude Models on Google Cloud (Anthropic managed), so the app's model choice does not limit it on any of those three platforms. The developer adds a `web_fetch` tool to the request's `tools`, shown here with the Python SDK on the Claude API:

```python
client = anthropic.Anthropic()

response = client.messages.create(
    model="claude-opus-5-6",
    max_tokens=4096,
    messages=[
        {
            "role": "user",
            "content": "Read https://example.com/rules and explain how ties are broken",
        }
    ],
    tools=[
        {
            "type": "web_fetch_20250910",
            "name": "web_fetch",
            "max_uses": 5,
            "citations": {"enabled": True},
        }
    ],
)
```

Fetching adds no charge beyond standard token costs.